**`Request too large` in Claude Code**

`Request too large` is the request error Claude Code shows for an oversized request. A longer wording states the ceiling outright: `Request too large for the API's 32MB request limit`. The API in question is the Claude API, which Claude Code calls for model responses and which limits a request to 32MB.